**Does the output directory have to be `/host/outputs`? That path doesn't exist on my server, and I'd like results on a different disk.**

Any host directory works; `/host/outputs` is only the name used in the example spawn script for self-hosted Claude Managed Agents sandboxes (beta). The script creates one subdirectory per session:

```bash
mkdir -p "/host/outputs/$ANTHROPIC_SESSION_ID"
```

It then mounts that subdirectory with this flag on `docker run --rm`:

```bash
-v "/host/outputs/$ANTHROPIC_SESSION_ID":/workspace
```

Change the path in both places and keep `/workspace` as the target. The mount is what lets you retrieve the session's deliverables after the sandbox exits. Expect more than finished work in there, because the directory also collects the downloaded `skills/` tree and any intermediate files.